**Help! My schema requires a `phone` field, my prompt says "return null if there's no phone number," and Claude Opus 5.6 sometimes gives me a number that isn't in the email. Should I retry?**

Retrying might not fix it, because the trouble is in the schema. With structured outputs or strict tool use, when a schema requires a value that the input text doesn't contain, Claude Opus 5.6 can invent one or fail to match the schema. A prompt that asks for `null` also needs a schema that permits `null`.

Either make `phone` optional or allow `null` for it:

```json
{ "phone": { "anyOf": [{ "type": "string" }, { "type": "null" }] } }
```